Site metrics, funnels, impact, journeys, page comparisons and page group metrics each have a matching compute tool in one Claude marketplace plugin. The tool names are computeSiteMetrics, computeFunnel, computeImpact, computeJourney, computePageComparison and computePageGroupMetrics, and these six belong to the Contentsquare plugin, which lets users ask Claude natural language questions about their analytics.